A paralegal named Devin, whose firm is on the Claude Team plan, wants Claude to summarize an email thread about a contract. He starts connecting Microsoft 365, is never asked what kind of account he has, and signs in with his own Outlook.com address out of habit. The sign-in fails.

Claude's Microsoft 365 connector gives Claude access to Outlook, OneDrive, SharePoint, and Teams through the user's own Microsoft account. On Team and Enterprise plans, it supports work or school accounts only, so a personal Outlook.com login isn't an option for Devin. Anyone with a work or school account who wasn't asked which account to connect should confirm that they're signing in with that work or school account. Devin tries again and enters the address that his firm issued to him.